**Q: On Claude Code v2.1.305, lots of MCP tools, connecting straight to the Anthropic API. Getting `Prompt is too long` and I don't believe it. Can that message be wrong?**

On that specific version, yes. `Prompt is too long` ordinarily means the conversation plus attached files exceeds the model's context window. On Claude Code v2.1.305, though, with many MCP tools and a direct connection to the Anthropic API, the message can hide an unrelated 400 or 422 error that the API returned. Your setup matches all three conditions, so the real cause may be something other than size. Update Claude Code to v2.1.306 or later, which shows the original API error.